**`items.traces.content_mode`**

`content_mode` is a read-only String inside the `traces` block of each item returned by `anthropic_telemetry_destinations`, a data source in the Anthropic Terraform provider that lists telemetry destinations. The attribute says what the spans exported to that destination contain. Its available values are "metadata_only" and "content".

```
items.traces.content_mode   # "metadata_only" or "content"
```